Three kinds of session can lose their `/workspace` volumes at any moment on a self-hosted Claude Managed Agents server: those that were terminated, those that were archived, and those that were deleted. A coordinator that runs the agent as a subagent is also left uncovered if nobody paused the coordinator itself. An operator who needs files from any of these can't count on having paused the agent, because all four cases fall outside what an agent pause protects.